`notifications/tasks/created` is the notification a server sends to signal that a task is ready for polling, as designed in the Model Context Protocol (MCP) proposal SEP-1686 (created 2025-10-20). Servers that create tasks are required to send it. The proposal chose this over returning task metadata synchronously in the initial response, an alteration of response semantics that the earlier proposal #1391 had suggested. SEP-1686 is preserved as a historical record of the experimental tasks feature in the `2025-11-25` specification; the draft specification moves tasks into the `io.modelcontextprotocol/tasks` extension.